A machine with little or no history of its own can still be diagnosed from technicians' notes, since the same model in the next bay may have been failing in the same ways for years. That reasoning is why a search of close-out notes (what technicians write when closing work orders) covers the failed asset first and same-model siblings second. Age matters less than fit: an exact symptom match that is two years old beats last month's generic entry, as similarity is weighted ahead of recency. These are instructions to Claude in the breakdown-diagnosis skill of Anthropic's Claude for Manufacturing plugin.